The move from In use to Unavailable for a Claude customer-managed encryption key (CMEK) begins when the customer disables the key or removes Anthropic's access to it. Applying the change can take up to 1 hour, and requests in flight during that window might still succeed. After it, requests fail. Within about an hour of the key being disabled, Anthropic can no longer decrypt the data that the key protects.